**Q: How does month-end-prep build the month's register from Zoho Books? Is one list call enough?**

No. In Anthropic's Small Business plugin, the month-end-prep skill builds a Zoho Books register from three document lists:

- `list_invoices` with `date_start` / `date_end` and `per_page` up to 200 returns customer invoices; its `status` filter covers `paid`, `unpaid`, `overdue`, `draft` and `void`.
- `list_expenses` with the same date parameters returns money spent, coded to an `account_name`, with `vendor_name` and `status`.
- `list_purchase_orders` for the month returns open commitments to vendors.

Documents in `draft` or `void` status are left out of the close. Claude is told to keep paging until `page_context.has_more_page` is false, because a single page is not the month.